# How to fetch metadata for a file that Claude generated in a chat

These steps use the Claude Compliance API to look up a generated file, meaning a file that the assistant created via tool use.

**1. List the chat's messages.** Call `GET /v1/compliance/apps/chats/{claude_chat_id}/messages` for the chat in question.

**2. Collect the file ids.** In that response, the ids are at `chat_messages[].generated_files[].id`. Each one is a string along the lines of `claude_gen_file_abc123`.

**3. Keep each id unchanged.** The id is an opaque string, so there is nothing to parse out of it. There is also no need to screen the list by format, because the metadata endpoint accepts every id that the messages endpoint lists there.

**4. Request the metadata.** Put the id in the `claude_gen_file_id` path parameter of `GET /v1/compliance/apps/chats/generated-files/{claude_gen_file_id}`. With curl, the call looks like this:

```bash
curl https://api.anthropic.com/v1/compliance/apps/chats/generated-files/$CLAUDE_GEN_FILE_ID \
    -H 'anthropic-version: 2026-10-21' \
    -H "Authorization: Bearer $ANTHROPIC_COMPLIANCE_API_KEY"
```

The shell variable `CLAUDE_GEN_FILE_ID` holds the id from step 2, and `ANTHROPIC_COMPLIANCE_API_KEY` holds the compliance API key, which travels as a Bearer token in the `Authorization` header.

**5. Check the headers.** The endpoint takes an `anthropic-version` header, a string, set to `2026-10-21` in the command above. It also takes an `x-api-key` header, which is an optional string and which this command leaves out.

The reply is a JSON object of metadata about the generated file.